The `anthropic_beta_bedrock_memory` resource in the Anthropic Terraform provider accepts five arguments. Three are required, and all three are strings: `content`, `memory_store_id` and `path`. The other two are optional: `betas`, a list of strings, and `precondition`, a nested attribute. The resource manages a memory, which is a text document at a path inside a memory store.